**Q: Our Macs already have an MDM profile with a full Claude Desktop 3P configuration. We've now set things up in the Enterprise Admin Console. Will devices switch over on their own?**

No, the user has to move each device. When an MDM profile contains any key other than app-behavior keys, Claude Desktop on third-party (3P) keeps using the profile's configuration until the device's user moves it to the Enterprise Admin Console's configuration by signing in. That move requires Claude Desktop 2.37337.0 or later, so update older installs first. This assumes the profile has no key that restricts the deployment mode; with such a key, the app ignores the console entirely.